A cloud architect supports two business units, one on Vertex AI and one on Amazon Bedrock. After a Claude Desktop update, she notices that the same short model name selects different models in the two units.

The name is `sonnet`. In third-party (3P) deployments, Claude Desktop v18.19841.1 (2026-12-01) changed it to mean Sonnet 5.5 instead of Sonnet 4.5 with Vertex AI and Foundry. With Bedrock, `sonnet` still meant Sonnet 4.5, which explains the mismatch.

On Vertex AI and Foundry she can decide the mapping herself. The change doesn't apply when an entry in the `inferenceModels` setting has `anthropicFamilyTier` set to `sonnet`. That entry should name a current Sonnet that her account serves.